**Misaligned Claude coordinates on an image that looked small enough**

Bounding boxes that miss their targets on a 1075×1520 scan (A4 at 130 DPI) can be puzzling, as neither dimension reaches 1,568 px. A standard-tier Claude model nevertheless processes that scan at 924×1307 and reports positions in the smaller image. Counting 28-pixel patches explains it: 39 across times 55 down is 2,145 tokens, over the tier's budget of 1,568. No other oversight misaligns coordinates on the Claude API as often as checking side lengths while forgetting the visual token limit.